**When the command goes to the wrong machine**

A user asks `claude-sonnet-5-6` to count lines in a log file on their laptop, and the command is sent to Anthropic's sandbox, where that file does not exist. A related error is looking in the local shell for something that was produced in the sandbox. Either can sometimes happen when a Claude API application provides the code execution tool together with its own code-running tool. The fix is written in the system prompt: instructions that spell out how the two environments differ.